An e-commerce team routes product-description requests through a gateway that balances traffic across several workspaces, platforms and models. Retries after refusals often miss their discount even though the request bodies are copied exactly.

The cause is visible in `usage.fallback_credit`, the outcome object of fallback credit. In this Claude Platform beta (`fallback-credit-2026-07-01`), a refusal returns a token that a retry on another model redeems within 5 minutes. Its `reason` tells the gateway what to do:

- **`invalid_target_model`:** the chosen model isn't a permitted fallback model for this refusal, so switch to a permitted one.
- **`wrong_organization`, `wrong_workspace`, `wrong_platform`:** the token was issued somewhere else, so send the retry from where the refusal came.
- **`temporarily_unavailable`:** the token couldn't be checked, so resend the same request.

Recording the origin of each refusal lets the gateway pin the retry to it.